An extra 100-200 ms of latency and roughly $0.002 in API fees on every query is the price of the best precision in the Claude Cookbook's contextual retrieval guide, published September 13, 2024. In return, the correct chunk showed up among the top 10 results for 95% of queries (Pass@10) on the guide's codebase dataset. RAG systems that put accuracy first and can accept slower responses are pointed to this option, the full reranking pipeline.